A law school clinic in California deals with both state and federal deadlines, and a student's due date needs something rough to be checked against. Claude for Law School Clinics, the legal-clinic plugin in Anthropic's claude-for-legal repository on GitHub, keeps approximate ranges for this purpose. Its federal ranges load every time, alongside any state's set. The California ranges and the federal table are found together in `legal-clinic/references/plausibility-bands/CA.md`.